**Q: I keep seeing Zoom scope strings full of colons, like `meeting:read:list_meetings:admin`. How do I read one?**

That is a granular scope, Zoom's fine-grained scope type for new apps. The zoom-oauth skill in the Zoom plugin gives the format as:

```
<service>:<action>:<data_claim>:<access>
```

The service is something like `meeting`, `webinar`, `user` or `recording`. The action is one of `read`, `write`, `update` or `delete`. The data_claim names a data category, such as `participants` or `settings`. The access part is `admin`, `master`, or empty, where empty means user-level access. In `meeting:read:list_meetings:admin`, the service is `meeting`, the action is `read`, the data claim is `list_meetings`, and the access level is `admin`.